`projects/<project>/memory/`, `keybindings.json`, and `themes/*.json` are Claude Code items that exist only at global scope, under `~/.claude/`, and none of them is committed to git. The `memory/` directory holds auto memory, which is Claude's notes to itself across sessions. `keybindings.json` defines custom keyboard shortcuts. The JSON files in `themes/` define custom color themes.